Blank text messages have been reaching clients of a hair salon. Its rebooking assistant, built on Claude Sonnet 5.5, forwards whichever content block comes first in each Claude API response.

A response is made of typed blocks, and with Claude Sonnet 5.5 the first one isn't always `text`. Under adaptive thinking, where the model can think before answering, a response can begin with a `thinking` block. With the default `display: "omitted"`, that block's `thinking` field is empty.

Turning off up-front thinking with `thinking: {"type": "between_tools"}` doesn't make position reliable either. A response can then begin with a progress-update `thinking` block, which carries a summary of a note the model wrote about its work.

The assistant should go through every block, check its type, and build the client's message from the `text` blocks, whichever thinking setting is in use.